**Staying on one model version in the Claude Code terminal**

A new session can start on a newer model that replaced the one you picked earlier. If you want the same version each time you work in the terminal, save that version by its full model ID. The command for Opus 5.5 is `/model claude-opus-5-5`. Project or managed settings, `ANTHROPIC_MODEL` in your shell, or an organization default can still take priority over what you save.